A ferry operator's timetable assistant works in testing, and a new teammate reviewing its settings wonders why the Claude model name starts with `au.` while a sample elsewhere starts with `global.`. On Amazon Bedrock's `bedrock-runtime` endpoint, that first piece of a Claude model ID decides how the request is routed.

`global` selects the global endpoint, which routes dynamically for maximum availability. Any other prefix selects a regional endpoint, and each one is named for its geography: `au` stands for Australia and `jp` for Japan. A regional request should be sent to an AWS region the prefix covers, such as `ap-southeast-2` for `au.` or `us-west-2` for `us.`.

Before swapping one prefix for another, the teammate should check the model itself. Claude models on Bedrock differ in which endpoint types they offer, so a prefix that works for one model is not guaranteed for the next.